Taking the `Bash` tool away from a Claude Code session on macOS, Linux, or WSL also takes away the route Claude normally uses to search, which is running `find` and `grep` in its shell. In that case Claude Code supplies dedicated search tools instead. Whether `Bash` was removed through `--restricted`, through `--disallowedTools`, or by a deny rule in your permissions, the Glob and Grep tools come back for the session.